**Four reasons behind `thread_not_found`**

`thread_not_found`, the 404 code for a Claude API message thread (beta) that can't be continued, has several possible causes. Four of them concern the thread's state or its latest response:

- The thread expired.
- The previous response is still generating.
- A fallback model wrote the previous response.
- The API served the previous turn without storing it, as happens when `max_tokens` cuts off a tool call at the end of the response.

The error itself doesn't say which one applies.